`claude plugin validate` doesn't follow symlinks inside the directory you name, and Claude Code reports them according to where they sit. When a `skills`, `agents`, or `commands` directory under the plugin root or the `.claude` root is a link, you get a warning that nothing in it was read. When an entry inside one of those directories is a link, Claude Code skips it and warns, per directory, how many entries it skipped that a session would load.